**Session budget removal is permanent**

A session budget in Claude Managed Agents (beta header `managed-agents-2026-04-01`) is an enforced spend cap on a single session, measured at public list prices. Attachment is create-only: the budget is set on `sessions.create` and at no later point. Removal is permanent for the same reason. After `sessions.update` is called with `budget=None`, the session has no budget, and a session with no budget cannot gain one. Raising or lowering an existing cap remains possible only while the budget is still attached.